`CLAUDE_GATEWAY_LOG_LEVEL=debug` makes the Claude apps gateway log extra detail at each sign-in and refresh: the names of the claims in the id_token that the identity provider returned. If `userinfo_fallback` supplied any claims from the provider's userinfo endpoint, their names are logged as well. Claim values are left out.

```bash
export CLAUDE_GATEWAY_LOG_LEVEL=debug
```

An administrator can use the logged names to diagnose the gateway's `email_claim` and `groups_claim` settings, and no personally identifiable information (PII) is logged in the process.